**`mention_type` and `success` on `claude_code.at_mention`**

Two attributes describe each `claude_code.at_mention` event that Claude Code sends over OpenTelemetry. `mention_type` says what kind of `@`-mention it was: `"file"`, `"directory"`, `"agent"`, `"mcp_resource"`, or `"peer"`. A value of `"peer"` indicates that the user mentioned another of their own Claude Code sessions, and it requires Claude Code v2.1.232 or later. `success` holds `"true"` or `"false"` and records whether the mention resolved successfully.